**Scaling up document answers from Claude while keeping their sources**

A team that summarizes a large set of reports with the Claude API may want to submit the work in batches, count tokens for its requests, and cache reports that get queried repeatedly. None of these needs forces the team to give up verifiable references to the original text. Batch processing, token counting and prompt caching are all compatible with the citations feature. Structured outputs is not, so such a pipeline cannot add `output_config.format` to requests that have citations enabled.